A developer maintains an invoice-parsing service that runs on Claude Haiku 5.5, and a colleague hands her schema advice written for a newer model. Before applying it, she should check which group her model belongs to.

Her service relies on structured outputs, the Claude Platform feature that constrains output to a JSON schema. It has two forms: JSON outputs, which shape Claude's response, and strict tool use, which is enabled with `strict: true` on a tool. An earlier group of models handles this feature differently from later ones. The group consists of Claude Mythos Preview and every model with a version number of 5.5 or lower, such as Claude Haiku 5.5 and Claude Fable 5.2.

The differences fall in four areas: responses, schema rules, complexity limits and schema caching. Since Claude Haiku 5.5 is in the earlier group, she should review the advice against each of those areas.